**Resuming Claude Code and background processes**

`claude --resume` and `claude --continue` reopen an earlier Claude Code session, but they don't restart the background Bash commands and monitors that were running when that session ended. This differs from tasks scheduled with `CronCreate`, which are restored apart from a few exceptions such as expired ones. If you still need one of those background commands or monitors, ask Claude to start it again.